**Planning a job that covers every Slack channel**

Checking a whole organization's Claude setup starts with inventory: workspaces first, then each workspace's channels, then channels stored under the ID of a connected Enterprise Grid. Access comes next. List the Bundles (named sets of access) and their targets, and pair each target with its channel or workspace. After that, look in claude.ai for anything the lists omit, and finish by flagging policy violations. The lists are paginated, so read all pages. This sequence is the every-channel audit of the Claude Tag API, a beta for Claude Enterprise organizations only.